**Q: My understanding is that Ramp's Inspect agent only picks up GitHub issues. Is that the extent of it?**

No, its range is wider than GitHub issues. Inspect is Ramp's internal background agent, and CTO Rahul Sengottuvelu listed several kinds of requests it takes when he appeared on Anthropic's "Office Hours with Boris Cherny." Ramp employees can ask Inspect to solve a support ticket or to fix a GitHub issue. They can also ask it to look at a Sentry error, a Linear ticket or a Zendesk ticket. He ended the list with "whatever it may be." Sengottuvelu presented this alongside Ramp's effort to give Inspect all the tools that a product engineer or designer at the company would have.